An events company updates its scheduling agent to a newer Claude model. The update call succeeds, yet sessions then report an error whenever they call the model. The developer assumed that an accepted update proved everything was in order.

On Claude Managed Agents (beta), one cause of this pattern is data retention. If the new model has a data retention requirement that the workspace does not meet, the agent update can still go through. The problem shows up later as a `session.error` event when a session calls the model.

An access check before the update catches this. It has three parts:

1. The workspace can use the new model.
2. The workspace's rate limits for that model are high enough.
3. The workspace meets any data retention requirement for the model.

The developer confirms all three before changing `model` on the agent definition.